**Q: Which terms cover "Sign in with Claude", and can I treat its endpoints as fixed?**

Don't treat them as fixed. Signing in with Claude, which lets people use a Claude account to log in to your application, is a Beta Service. That means it is prerelease software, provided under your agreement with Anthropic, such as the [Commercial Terms of Service](https://www.anthropic.com/legal/commercial-terms), and under the [Service Specific Terms](https://www.anthropic.com/legal/service-specific-terms). Endpoints, parameters and behavior can all change while the beta lasts, and the feature might not be suitable for production use. Factor both points in when you decide how much of your login depends on it.